# Decision Guide: Where to Use Claude

Anthropic offers Claude in its own apps, inside other companies' apps, and through cloud providers. The cases below follow Anthropic's Claude product overview.

**You want Claude itself, on whatever device is at hand.** Use it on the web, on desktop or on a phone.

**Your work happens in the browser.** Claude in Chrome places Claude inside Chrome, available wherever you browse.

**Your day is spent in Microsoft's apps.** Claude for Microsoft 365 puts Claude inside the Microsoft 365 apps you already use.

**Your team works in Slack.** Claude Tag is the product for working with Claude directly in Slack: you tag Claude and it carries out the work. Check your plan first, because Claude Tag is available on Team and Enterprise plans.

**Your organization prefers its own cloud provider.** A Claude account is one route in. The alternative is to access Claude through Amazon Bedrock, Gemini Enterprise Agent Platform or Microsoft Foundry.

**You previously used Claude Cowork.** Cowork and chat are now integrated within Claude.ai. Anthropic says everything is where you left it, naming chats, projects, artifacts, connectors and skills, so you can open the app and resume.

| Situation | Option |
|---|---|
| Direct use | Web, desktop or mobile |
| Browsing | Claude in Chrome |
| Microsoft 365 apps | Claude for Microsoft 365 |
| Slack, on a Team or Enterprise plan | Claude Tag |
| Own cloud provider | Amazon Bedrock, Gemini Enterprise Agent Platform, Microsoft Foundry |
| Former Cowork user | Claude.ai |